`AnthropicClient`, when constructed with an empty `new()` in the Anthropic C# SDK, looks up its credentials in the environment. It can use the `ANTHROPIC_API_KEY` variable, the `ANTHROPIC_AUTH_TOKEN` variable, or a profile created by `ant auth login`. This form is the preferred one for local development against the Claude API, and the key should not be hardcoded in the program.

```csharp
using Anthropic;

AnthropicClient client = new();
```